Suppose an agent in Claude Managed Agents (beta) should use the full agent toolset without checks but stop for confirmation before every bash command. The toolset-wide rule goes in `default_config`, and the exception for the single tool goes in `configs`, spelled `Configs` in C# and Go. Supply the entry in `tools` at agent creation, as in this Python call:

```python
agent = client.beta.agents.create(
    name="Coding Assistant",
    model="claude-opus-5-6",
    tools=[
        {
            "type": "agent_toolset_20260401",
            "default_config": {"permission_policy": {"type": "always_allow"}},
            "configs": [
                {"name": "bash", "permission_policy": {"type": "always_ask"}},
            ],
        },
    ],
)
```